**What does Claude's output actually look like when you hand it a table and an English question? Got a real example?**

The Claude Cookbook notebook "How to make SQL queries with Claude", a Python example with its model set to `claude-opus-5-5`, includes one. Claude received the schema of an employees table (columns id, name, department and salary) and the question "What are the names and salaries of employees in the Engineering department?" The prompt asked for only the SQL query. Claude generated:

```sql
SELECT name, salary
FROM EMPLOYEES
WHERE department = 'Engineering';
```

When the notebook ran this query on its five-row SQLite test database, it returned `('Jane Smith', 75000)` and `('Emily Brown', 80000)`, the two Engineering employees in the sample data.